`client.organization.plugins.versions.create` is the Anthropic Python SDK method that uploads a new version of a plugin through the Claude Enterprise Plugins API. It takes the plugin ID, a `files` list and `release_notes`, and it returns the version. A zip archive is opened in binary mode and passed inside the list. The plugin must be organization-owned and in a `manual` marketplace.

```python
client = anthropic.Anthropic()

with open("dist/sales-toolkit.zip", "rb") as archive:
    version = client.organization.plugins.versions.create(
        "plugin_01Hq3vX8kZcN2mB7pR4tY9wL",
        files=[archive],
        release_notes="Adds the call-prep command.",
    )
```